**Self-test: forward proxy values for a Claude Enterprise MCP tunnel (Helm)**

These questions apply only to networks that have a forward proxy.

1. Which environment variable holds the forward proxy's address, and how does the address start?
2. Internal MCP servers shouldn't be reached through the forward proxy. What goes in `NO_PROXY`?
3. How many times does the address appear as an environment value in `values.yaml`?
4. May the address embed a username and password?
5. When do the forward proxy values include `networkPolicy`?
6. How is a custom `tunnel-client` image selected?

**Answers**

1. The variable is `HTTPS_PROXY`, the address starts with `http://`, and `HTTP_PROXY` is not set.
2. Nothing goes there. The forward proxy handles only connections to Anthropic, so the variable isn't needed.
3. It appears twice, for the setup component and for the tunnel client, merged into existing keys such as `tunnel`:

```yaml
setup:
  extraEnv:
    - {name: HTTPS_PROXY, value: "http://proxy.example.corp:3128"}
tunnel:
  client:
    extraEnv:
      - {name: HTTPS_PROXY, value: "http://proxy.example.corp:3128"}
```

4. It may not, because the address is stored in the pod spec and the Helm history. A forward proxy rule that passes the stack without credentials is the preferred arrangement.
5. They include it only when the chart's egress policy is used (`networkPolicy.egress.enabled: true`). The `anthropic` key then receives the forward proxy's port and IP ranges, as in `anthropic: {port: 3128, cidrs: [10.20.0.15/32]}`.
6. Set `repository` and `digest` under `tunnel.client.image`. The matching key for `tunnel-gateway` is `gateway.image`. List a pull Secret under `imagePullSecrets`, create it before deploying, and check the rendered chart for your digests.